The first model to be fully contained inside Salesforce's trust boundary, by Salesforce's own naming, was Claude. That designation came in October 2025, when Salesforce also made Claude a preferred model for Agentforce 360. Anthropic records both points in its customer case study "Re-engineering how a global enterprise builds itself," originally published Oct 26 2026.